**Which versions of the code execution tool can I pair with Claude Haiku 5.5? I'm reviving a data-crunching script from the Claude Haiku 3.5 days and don't remember what it used.**

Claude Haiku 5.5 accepts `code_execution_20250825` and later versions. Open the script and look at the version string it sends for the code execution tool in its Messages API requests. If you find `code_execution_20250522`, that is the older, Python-only version, and you have to move to `code_execution_20250825` or a later one as part of switching the model to `claude-haiku-5-5`. A script that already declares `code_execution_20250825` or something newer needs no version change for this tool, though the rest of the migration from Claude Haiku 3.5 still applies.